`ANTHROPIC_SMALL_FAST_MODEL_AWS_REGION` stopped applying to one kind of request in Claude Code 2.1.335 (December 3, 2026). The case is an Amazon Bedrock or Mantle request for a main model that is actually the small fast model under another spelling. Such requests were changed to go to your main AWS region instead of the region in that variable.